**Comparison: watching the snapshot or watching the trend, according to Ramp**

Ramp Chief Technology Officer Rahul Sengottuvelu contrasted two ways of looking at AI models in "Building for the model that doesn't exist yet," an Office Hours conversation with Boris Cherny, who created Claude Code at Anthropic. Cherny had asked what he would tell fellow CTOs who are adopting agents.

| | Current snapshot | Rate of change |
|---|---|---|
| What is observed | The models and tools of today, which Sengottuvelu said reflect a lot of progress and include great tools | How much things have changed over the last few years, which he said gets less attention |
| What it shows | What is available now | A pattern of rising intelligence and agency, meaning models' ability to do more things |
| What a team builds for | What is available today | What comes 3 to 6 months down the line, the horizon he said Ramp had tried to build for |
| His assessment | A team playing catch-up might already be too late when it ships | Attention to the scaling itself had been very helpful for Ramp |

Sengottuvelu hedged his warning about the first approach, saying that "sometimes when you're playing catch up and you're building for what's available today, it might already be too late by the time you ship."

Remarks from earlier in the same conversation fit the second approach. Sengottuvelu said Ramp always expected to stay on the latest frontier and did not want features or people to overfit on a certain model's behavior. Ramp Staff Software Engineer Austin Ray said that part of how shared tooling came about was the platform team's vision of "we're going to need this when the model gets smarter."